Retries, and people who sign in to both Claude Desktop and Claude Code, are why a sign-in estimate for the Claude apps gateway gets doubled. The estimate itself starts from developers per shared egress address, found by dividing the headcount by the address count. From that group, work out how many will sign in during a single `window_seconds` period (10 minutes unless changed). Twice that figure is the number to enter as `max` for each of the gateway's per-address `rate_limits`.